**Q: How strict is `quote-build` about gaps in a geometry estimate, specifically a feature missing `source_ref` or an empty `model_checks`?**

The claude-for-manufacturing plugin's geometry estimate contract treats those two gaps differently. A `source_ref` records where a feature was read from, for example `"drawing p1, view A, zone B3; KC-1"`. A feature without one is blocked by `quote-build`, since an unsourced feature is an inference; the block applies to that feature.

`model_checks` holds comparisons such as the model's bounding box against the drawing and its volume against a hand calculation. When it is null, `quote-build` only degrades, and it says that the model was not checked against a hand calculation.